One helper function in a customer-survey analyzer builds every token call and always appends `scope=billing:attribution`. Renewing a customer's access fails each time with `invalid_scope`. Under Claude Platform OAuth, a beta whose behavior can change, a refresh of a billing connection must not send a `scope` parameter, so the helper should send only `grant_type=refresh_token`, the `refresh_token`, and the client authentication parameters.

The pushed authorization request (PAR) and token endpoints return `invalid_scope` in two other situations. The requested scope may not be allowed for the app, or `billing:attribution` may have been removed from the app. The removal case has a side effect: a code exchange that fails this way uses up the authorization code, so sending the same code again can't work.